`helm upgrade` reruns setup for a Claude Enterprise MCP tunnel on Helm after you delete the certificate authority (CA) that setup created. Use the chart version and digest you recorded, and make no further edit. Argo CD installs start a manual sync in place of this command.

```bash
helm upgrade mcp-tunnel \
  oci://us-docker.pkg.dev/anthropic-public-registry/charts/tunnel:<chart-version>@<chart-digest> \
  -n mcp-tunnel \
  -f values.yaml &&
  kubectl -n mcp-tunnel rollout status deployment/mcp-tunnel &&
  kubectl -n mcp-tunnel get pods -l app.kubernetes.io/component=gateway
```

Replace `mcp-tunnel` if your install uses another name.